# Questions from non-lawyers about signing a DPA with claude-for-legal

These answers describe the dpa-review skill in the privacy-legal plugin of Anthropic's claude-for-legal repository, which reviews a Data Processing Agreement (DPA) against a team's playbook of negotiating positions.

**Why does the skill raise a warning before I sign?**
Its signing gate tells users whose configured Role is Non-lawyer that signing a DPA is a legal act. The signature binds the company to specific data-protection obligations, and those obligations flow to regulators and to data subjects.

**What do I get if no attorney has reviewed the DPA with me?**
The skill has Claude generate a one-page brief that you can take to an attorney. Five items go into it: the counterparty, the direction (whether your company is processor or controller), the terms that deviate from the playbook along with how they were resolved, any fallback decisions still open, and three things to ask the attorney before executing.

**Where can I find an attorney?**
According to the skill, your professional regulator's referral service is the fastest starting point for finding a licensed attorney, solicitor, barrister or other authorised legal professional. That means the state bar in the US, the SRA or Bar Standards Board in England & Wales, and the Law Society in Scotland, Northern Ireland, Ireland, Canada and Australia. Elsewhere, it means your jurisdiction's equivalent.

**Can the skill write a fresh DPA for me instead?**
Drafting a DPA from scratch is outside its scope. When the answer is to use the team's own template, the skill pulls that template from the seed docs path in the plugin's config CLAUDE.md.